**A missing helper program at import time**

A claude.ai import in Claude Desktop on third-party (3P) needs a particular version of the Claude CLI binary, the helper program that also runs conversations. When that version isn't on the computer at the moment you click **Import**, the app attempts the download before importing, provided it is version 4.23118.0 or later. During the wait, the wizard displays **Downloading the program that converts your chats…**.